Can a model that requires data retention run under zero data retention when a company uses Claude in a vendor's product? It can for the company's internal use, after Anthropic approves an application from the vendor's link, provided that the vendor holds Legacy zero data retention (Legacy ZDR) and has finished its own steps with Anthropic. Requests under the Cyber Verification Program don't qualify. Such models are called Covered Models, and the arrangement that puts them under the vendor's Legacy ZDR is the data retention exemption.